**`lockedEffortLevel` (Claude Code managed setting)**

`lockedEffortLevel` is a setting that Claude Code, Anthropic's agentic coding tool for the terminal, added in version 2.1.340. It belongs to managed settings, the configuration that admins apply for their organization. The changelog entry for the release gives its purpose in one line: it exists "so admins can lock the effort level for their organization."